Picture a report generator whose Claude API requests can take more than 10 minutes. While it waits, a network along the path might treat the connection as idle and drop it. How long that takes varies, and the result can be a failure or timeout before Anthropic's response is received. For workloads like this one, consider either the streaming Messages API or the Message Batches API. A large `max_tokens` value is best avoided when neither of them is in use.